A finance-minded co-owner of an online pet-supply shop asks a simple question every month: which advertising channel is actually worth the money? Answering it means stitching together numbers from different platforms. Adspirer, a plugin on the Claude marketplace, says in its listing that its reporting shows blended metrics side by side across channels: ROAS (return on ad spend), CPA (cost per acquisition), CPC (cost per click), CTR (click-through rate), conversion rate, impression share, ACoS (advertising cost of sales) and TACoS (total advertising cost of sales). It also reads Google Analytics (GA4), Search Console and Tag Manager alongside the ad platforms. He gets the channel comparison in one view, with site analytics next to it.